# Decision Guide: Choosing a Customization Posture in Claude Enterprise

A customization posture is an organization's rule for who may create, share, and scale skills, plugins, and projects in Claude Enterprise. No single posture suits most companies. The choice tracks how your company already handles the tools its own people build.

**Do you want members to experiment freely, and do you have a CoE or champions group to vet what spreads beyond the builder?**
Choose *Open build, reviewed spread*. Anyone can build customizations for themselves, and nothing a member submits enters the organization library until a reviewer approves it.
Settings: Skill sharing on, Publishing set to "Requires review".

**Does a staffed central team already own how internal tools get made and scaled?**
Choose *Centralized*. That team builds and vets everything, and members install from what is published to the organization. Everything in use meets your standards, and the trade is slower spread.
Settings: Skill sharing off, Publishing set to "Off", Owner provisioning only.

**Is the organization small or high-trust, with members who would sanity-check each other's work anyway?**
Choose *Fully open* if formal review would only slow them down. Anyone builds, shares, and installs. Vetting is social rather than procedural, and nothing gates the spread.
Settings: all sharing on, Publishing set to "Open".

In these settings, Skill sharing means passing a skill or plugin to specific colleagues, Publishing means submitting one to the organization library, and Owner provisioning means an Owner uploading a skill for every member.

Once you have decided, open Organization settings. The create-and-share settings live there, along with code execution, projects sharing, and organization instructions.